Picking up a Claude Code session that was started in a different worktree of the same repository used to produce a printed `cd` command. That changed on April 7, 2026: version 2.1.94 resumed such sessions directly. The improvement covered other worktrees of the same repo, and it was made to the `--resume` flag.